**Memo: vetting a third-party gateway before Claude API traffic moves to it**

Preserved thinking binds each thinking block to what came before it. A proxy or library that alters requests can therefore make blocks fail the prefix check even when our code is unchanged. The proposal has two parts.

**Part one: prove that we can see a failure.** Send a three-turn session through our own code and the gateway to `claude-opus-5-6`, a model with preserved thinking. Each turn appends the user message and makes this Python SDK call:

```python
response = client.beta.messages.create(
    model="claude-opus-5-6",
    max_tokens=16000,
    thinking={
        "type": "adaptive",
        "block_binding": {"prefix_mismatch_behavior": "drop_block"},
    },
    system="Answer briefly." if turn == len(user_turns) else anthropic.omit,
    messages=messages,
    betas=["thinking-binding-controls-2026-08-01"],
)
messages.append({"role": "assistant", "content": response.content})
entries = response.input_transformations or []
for entry in entries:
    if entry.type == "thinking_dropped":
        print(entry.type, entry.path, entry.reason)
```

`user_turns` holds the three prompts and `turn` counts from 1, so only the final request gains a `system` prompt. We expect the third response to report `messages.1.content.0` and `messages.3.content.0` as `thinking_dropped` with reason `prefix_binding_mismatch`, or fewer if `claude-opus-5-6` skipped thinking on a turn. An empty list sends us back to check that the history holds any thinking block. Swapping in `"error"` should turn that request into a 400 error.

**Part two: look for changes we didn't make.** Where blocks fail without a planted change, we compare what the gateway sends against what we gave it. Where nothing fails, Claude Code isn't involved, and doubt remains, we record the request bodies of a conversation containing a compaction or a tool change. Each body, minus its new turns, is then compared with its predecessor.